Lovable, the app building platform powered by Claude, is natively connected to Claude.ai. Its Claude Marketplace listing describes what the connection allows: "With Lovable now connected to Claude.ai natively, you can go from idea to a deployed app - ideating, building, and shipping in one motion." The three activities named, ideating, building and shipping, span the path from a first idea to deployment.